**What your own loop must do when it serves a browser and a desktop**

Dropping the tool runner from a Claude Python or TypeScript SDK agent that combines the beta browser and computer toolsets leaves three jobs to your loop. It picks the right instance by comparing the call's `toolset_name` with the instance's `toolset_name` (TypeScript: `toolsetName`). It tracks failures per toolset in every turn, never in one shared flag. It replies to skipped calls with the right wording: the browser's text for browser calls and the computer's for computer calls. Calls are answered on the chosen instance through `tool_result`, named `toolResult` in TypeScript.